The address `mcp.xomedtech.com` is the host that the XO Medtech plugin for Claude connects to. That connection is made by the one connector listed in the plugin, which is called Xo. The plugin itself appears in the Claude marketplace and is meant for working XO Medtech outreach campaigns from an AI assistant.